**Reference: secrets and configuration in the `claude-agent` namespace**

A deployment of the Kubernetes tier of the Claude Agent SDK hosting cookbook (anthropics/claude-cookbooks) stores its settings in three secrets and one ConfigMap. The gateway mentioned below is the service that creates agent pods and routes each session to its own pod.

| Object | Kind | Keys |
|---|---|---|
| `anthropic-api-key` | Secret | `ANTHROPIC_API_KEY` |
| `gateway-tenants` | Secret | `GATEWAY_TENANTS` |
| `egress-proxy-tls` | Secret | `ca.crt`, `proxy.crt`, `proxy.key` |
| `agent-config` | ConfigMap | `AGENT_IMAGE`, `STANDBY_POOL_SIZE` |

`GATEWAY_TENANTS` is a comma-separated string of token:tenant pairs. In the cookbook's example each token is generated with `openssl rand -hex 16`, one for `tenant-a` and one for `tenant-b`.

The ConfigMap is created as follows, where `$REG` holds the image registry address:

```bash
kubectl -n claude-agent create configmap agent-config \
    --from-literal=AGENT_IMAGE=$REG/agent:latest \
    --from-literal=STANDBY_POOL_SIZE=2
```

`STANDBY_POOL_SIZE` sets how many warm standby pods the gateway keeps ready, and the example uses 2. The gateway's `/api/pool` endpoint reports the pool's present state to a caller holding any valid tenant token, as in `curl http://localhost:8080/api/pool -H "Authorization: Bearer $ALICE_TOKEN"`.

`AGENT_IMAGE` is the value that the gateway consults when spawning agent pods. Because the registry address is written into it at creation time, a later change to `$REG` calls for recreating `agent-config`. Substituting the new registry into the manifests with `sed` and reapplying them is not enough to repoint the agent pods.